The Claude Tag category called organizations with restricted changes includes organizations that store data outside the US. Membership in that category means that an organization can't add repositories to a Claude Tag Bundle, which can give Claude access to GitHub repositories wherever the Bundle is attached in Slack. Storing data outside the US is one case within the category. Bundle repositories are managed with the Claude Tag API, currently a beta offered to Claude Enterprise organizations only.